At a manufacturing company, Linear works in the Claude Office add-in, but the in-house inventory connector does not, and no telemetry is reaching the company's collector. The infrastructure engineer suspects the browser's cross-origin check and wants to know where each fix belongs.

Anthropic's claude-for-msft-365-install bootstrap guide explains that the add-in fetches from a browser, so responses must allow the origin `https://pivot.claude.ai` through CORS.

For each `mcp_servers[].url`, CORS lives on the MCP server itself. According to the guide, public ones such as Linear and Atlassian already allow it, while internal ones almost certainly don't until it is added.

For `otlp_endpoint`, CORS lives on the OTEL collector's HTTP receiver. Most collectors default to same-origin only, so the fix is to set `cors.allowed_origins` on the OTLP/HTTP receiver.

The engineer has two changes to make, one on the inventory server and one on the collector.